In Sign in with Claude (beta), a desktop, mobile or CLI app sometimes waits for the result of a sign-in. An app in that position must not get the result from the developer's back end, and polling the back end is one example of what to avoid. The risk is impersonation: someone else could sign in as the user.